**Q: Experienced C# dev, first week with Claude. How is `BetaContentBlock` modelled, and how do I get a strongly typed block out of it?**

`BetaContentBlock` is a discriminated union, meaning one wrapper type that holds exactly one of 18 variants. A response from the Anthropic C# SDK's beta Messages endpoint exposes `BetaMessage.Content` as `IReadOnlyList<BetaContentBlock>`. To narrow a block, call the `TryPick*` method for the variant you want; on a match it fills an `out` variable of the concrete type:

```csharp
foreach (BetaContentBlock block in resp.Content)
{
    if (block.TryPickToolUse(out BetaToolUseBlock? tu))
        Console.WriteLine(tu.Input["a"].GetInt32());
    else if (block.TryPickCompaction(out BetaCompactionBlock? compaction))
        Console.WriteLine($"compacted: {compaction.Content is not null}");
}
```

The compaction branch tests only for null, since that content can hold secrets.